Key provisioning for audit and compliance data follows a different path from key provisioning for product analytics. Productivity metrics for Claude Code and adoption figures for Claude Enterprise each come from an analytics API with a matching credential. Audit and compliance data comes from another interface with key types of its own, and access starts with a setup step. That interface is the Compliance API.